To reach the dialog for installing and managing plugins in the Claude Code VS Code extension, a user goes to the prompt box at the bottom of the chat panel, where prompts to Claude are written. Plugins extend Claude Code with skills, hooks, and Model Context Protocol (MCP) servers. The command that brings up their dialog is `/plugins`, while the dialog for adding an MCP server directly is opened with `/mcp`.